**Why does one `AsyncAnthropic` client get `auth_token` while the other gets nothing?** *Reading a teammate's Python for exposing an internal MCP server to Claude Managed Agents.*

They authenticate as different things. The script that declares the MCP tools on the agent uses your Claude API key, read from `ANTHROPIC_API_KEY`. Run it wherever you create agents and keep it off the worker host.

```python
client = AsyncAnthropic()  # declaration script
```

The self-hosted worker uses the environment key, which authorizes posting custom tool results:

```python
environment_key = os.environ["ANTHROPIC_ENVIRONMENT_KEY"]
client = AsyncAnthropic(auth_token=environment_key)  # worker
```

Because of this split, the worker host never needs your API key. Managed Agents is in beta. On Claude Models on Google Cloud (Anthropic managed), you write your own worker, and it uses Google Cloud credentials instead of the environment key.